**I've got a big chunk of work that would need lots of cloud sessions, and honestly I don't want to juggle them all myself. Can Claude Code manage them for me?**

Projects in Claude Code does this. A project is a single conversation in which Claude coordinates many cloud sessions for one body of work and reports back to you. A cloud session is a Claude Code session that runs in the cloud, the kind you start from a browser at claude.ai/code and that keeps going after you disconnect. With Projects, you stay in the one conversation, Claude handles the coordination across the sessions, and its reports come back to you.